Refusals and fallback is the Claude Platform topic that covers what to do when a classifier refuses a request. It is relevant to Claude Fable 5.2 (`claude-fable-5-2`), since requests to this model can meet classifier refusals. The approach has two parts: handle the refusal, then fall back by retrying the request on another Claude model.